A research librarian's tool returns a confident answer, but none of its helper agents appear to have done anything. The tool is a Claude Managed Agents (beta API) team in which a frontier orchestrator should delegate reading to cheap workers. If the orchestrator answers from its own knowledge without delegating, a frontier round-trip was paid for nothing. In the output of the Claude Cookbook orchestrator-pattern notebook, such runs show no `[spawn]` lines, so that absence is the symptom to watch for. Workers run as child threads of the session, so listing threads with the Python SDK gives another check (`BETAS` holds the beta flags passed on each call):

```python
threads = list(client.beta.sessions.threads.list(session_id, betas=BETAS))
workers = [t for t in threads if t.parent_thread_id is not None]
```

An empty `workers` list means that the session has no worker threads.